A data engineer notices that part of the morning's data never arrived, and nobody knows why. His first instinct is to poke at random logs, but he would rather work through the problem in order than guess.

The Firetiger plugin for Claude Code offers a command for this kind of incident:

```
/firetiger:investigate
```

Running it starts a structured diagnosis session. The session is meant to systematically track down error spikes, latency regressions or missing data, and his case is the third. A colleague facing a sudden jump in errors, or an endpoint that has become slower than it used to be, would start the same session. It is the incident-investigation end of the plugin's six slash commands, which begin with `/firetiger:setup`.